One text block or all of them: that choice comes down to a single statement when printing a Claude reply with the Anthropic PHP SDK. Both versions iterate over `$message->content` and test `$block->type === 'text'`, because the array can also hold non-text blocks. Left to run, the loop echoes each text block it meets. Stopping at the earliest match takes a `break;` placed after the `echo`.

```php
// All text blocks
foreach ($message->content as $block) {
    if ($block->type === 'text') { echo $block->text; }
}

// First text block only
foreach ($message->content as $block) {
    if ($block->type === 'text') { echo $block->text; break; }
}
```